Matching a Kubernetes token is only part of what a rule specifies in Workload Identity Federation (WIF) for the Claude API. In the example rule named `onprem-inference`, the lifetime is `"token_lifetime_seconds": 3600`, the scope is `"oauth_scope": "workspace:developer"`, and the workspace is `"workspace_id": "wrkspc_..."`. The Anthropic service account that matched tokens map to is given as follows:

```json
"target": {
  "type": "service_account",
  "service_account_id": "svac_..."
}
```

The link to the cluster's registered federation issuer is `"issuer_id": "fdis_..."`. All of these fields sit beside the `match` block in the federation rule.